One of the smallest edits in the 0.x to 1.x upgrade of the `anthropic` Python SDK applies to parse calls that explicitly turned streaming off. Such a call needs no switch to the streaming helper and no restructuring. Since neither `messages.parse()` nor `beta.messages.parse()` has a `stream` argument any longer, the fix is to remove `stream=False`.

```python
# Before: client.beta.messages.parse(..., output_format=Order, stream=False)
client.beta.messages.parse(..., output_format=Order)
```

`Order` stands for the Pydantic class that describes the output.